Raising an exception, and not executing tools, is the right response when a streamed Claude API turn ends without its output ever matching the schema. A Python manual tool loop detects this case from the final message's `stop_reason`, the field that says why the turn ended, and tests it ahead of tool collection. The value to compare against is `schema_enforcement_failed`.

```python
if response.stop_reason == "schema_enforcement_failed":
    raise RuntimeError("output never matched the schema")

tool_uses = [b for b in response.content if b.type == "tool_use"]
```